**What Claude Models on Google Cloud (Anthropic managed) covers at the top level**

Claude Models on Google Cloud (Anthropic managed) is the Claude API operated by Anthropic and reached through a customer's Google Cloud project. It serves the Messages API and the Models API, and it works with Claude Managed Agents and Claude Code. The offering publishes lists of supported features and a separate "Features not supported" list. If a feature appears on none of them, the Anthropic account representative can say whether it's available. Model coverage is a separate question, answered under **Availability** on each feature's own page.